A missing status field on a security control attestation activity in the Claude Compliance API can be expected. When an attestation was cleared, the attested status, `status`, is left out. When `action` is "attested", meaning that an administrator recorded an attestation for a control that had none, the earlier status, `previous_status`, is left out. Both rules apply to `org_security_control_attestation_updated` entries in the feed at `GET /v1/compliance/activities`.